**Question:** People keep calling the Claude Compliance API's cursors "opaque". What does that mean in practice for code that pages with `after_id` or `before_id`?

**Answer:** A cursor is the string that marks your place in a list, and "opaque" means that you pass it along without interpreting or building it. Three rules follow. Take the value for `after_id` or `before_id` from the `first_id` or `last_id` field of the previous page, copied exactly. Stop requesting pages when `has_more` is `false`. Never construct a cursor from an object's ID, even when the strings look similar. If the Compliance API can't decode the cursor that you send, it returns a 400 `invalid_request_error`, and resending the same value won't fix it.